A print shop's order system has an HTTP handler that decodes each incoming agent notification into a generic map, then digs through keys to guess what happened. Nothing in it proves who sent the request.

For Managed Agents webhooks, one call in Anthropic's Go SDK replaces that code. `client.Beta.Webhooks.Unwrap`, in the SDK's beta namespace, accepts the raw request body and the HTTP headers. It checks the signature with `ANTHROPIC_WEBHOOK_SIGNING_KEY` and hands back the parsed event. The kind of event is in `event.Data.Type`, which is the value to switch on.

```go
event, err := client.Beta.Webhooks.Unwrap(rawBody, r.Header)
if err != nil {
    http.Error(w, "rejected", http.StatusBadRequest)
    return
}
switch event.Data.Type {
// one case for each kind of event the shop handles
}
```

Here `rawBody` is the request body in its raw form, and `r` is the incoming request. The generic map is no longer needed.